**I'm not an admin, just a person in our team's Slack channel. Do I have to ask IT every time we want to change Claude's standing instructions there?**

Usually not. In Claude Tag (Claude in Slack), channel members can edit the channel's custom instructions, the standing guidance Claude reads in every session there, from the **Configure** page. The link to it is in the footer of any Claude reply in the channel, so you never open admin settings. By default this works for anyone in the channel who is also a member of your Claude organization. The exception is when the **Channel member edits** setting blocks members. The Configure page and admin settings write the same instructions, so your admin sees your edit on the channel's page, and you see theirs on the Configure page.